A summary sorted into strong, shaky and missed questions, plus a list of things to re-check before class, is what a law student receives after a drill of 6-10 predicted questions. Getting there involves pinning down the assigned reading, tilting the predictions toward how the professor tends to teach, and questioning the student Socratically, which means asking, waiting, pushing back and narrowing when they stall, with answers withheld. This sequence is the workflow of `/law-student:cold-call-prep` in Anthropic's anthropics/claude-for-legal repository.